**Get Tunnel Certificate and Archive Tunnel Certificate**

Get Tunnel Certificate and Archive Tunnel Certificate belong to the Claude API's organization MCP Tunnels endpoints, and both are deprecated. Each path has two placeholders: `{tunnel_id}` for the tunnel's ID and `{certificate_id}` for the certificate's ID. Get Tunnel Certificate is a GET on the certificate's path. Archive Tunnel Certificate is a POST on that path with `/archive` appended.

```
GET /v1/organizations/tunnels/{tunnel_id}/certificates/{certificate_id}
POST /v1/organizations/tunnels/{tunnel_id}/certificates/{certificate_id}/archive
```